**Rate limits when many subagents start together**

Hitting rate limits after a Claude Agent SDK agent launches a lot of subagents side by side points to the width of the dispatch. Smaller batches are the remedy: split the job up so that it does not all go out at once. The pattern behind the problem is a large parallel-subagent fanout, one of the SDK's known limitations for hosted deployments.